A frontend developer hears that visitors are having trouble on the signup page, and he wants to look at what real people experienced in their browsers, not just what the servers recorded. His company collects this in Datadog as RUM events, where RUM stands for real user monitoring.

Claude's marketplace lists a Datadog connector with two tools for that data: `search_datadog_rum_events` and `aggregate_rum_events`. After adding the connector to Claude, he can ask about the signup page in natural language, since the connector is for analyzing and investigating Datadog telemetry from Claude. The same listing also includes one tool that is not tied to a type of telemetry, `submit_mcp_feedback`, which is the last entry among the connector's 24 tools.